**Each line in our log file is one Claude API call, but a user's request usually triggers several. How do I turn those lines into something that tells me about latency?**

Group the lines by task. From every call, pull two things: its timestamp and the `usage` object, which holds that call's token counts. Then roll those values up so that all the calls serving one user request form a single record.

If answering a question takes your agent five calls, for example, the unit to study is the whole question, not each call in isolation. Logs like these are the cheapest evidence you can get about where a Claude API application spends its time. The calls have already happened, so analyzing them is unbilled.